When one billing account in Claude for government funds several organizations, its purchased seats have to be shared out among them. That job falls to tenant administrators, who distribute seats to the organizations in their deployment. If the account has a pool of seats, they split it on the Seats page, found in the tenant admin portal.